**Porting a shared "skip thinking" config to Sonnet 5.5**

*Our wrapper has one config line that sets the thinking type to `"disabled"`, written for Claude Sonnet 5. What should the Claude Sonnet 5.5 branch send?*

Give it the `between_tools` type. When Claude Sonnet 5.5 launched on September 28, 2026, this was one of five ways in which code written for Claude Sonnet 5 could break. To turn off up-front thinking, the request had to send this in place of `"disabled"`:

```json
"thinking": {"type": "between_tools"}
```

The setting came with a condition: it applied at `high` effort or below. If your wrapper also sets the effort level, make sure the Claude Sonnet 5.5 branch keeps it within that range.